When Brevo contacts are imported or migrated, one skill for Claude is meant to prepare the move, keep blocklists and channel consent intact, and check that the attribute mappings are valid. The Brevo Skills – Automations.app plugin, which bundles 12 Brevo skills in the Claude marketplace, provides it under the name brevo-contacts-and-consent.